# Design note: planning an MCP server for Claude Code

**Proposal.** An issue-tracker MCP server, written in Java, that asks users to sign in through the browser, offers a dashboard page, and ships a triage skill.

## Sign-in through elicitation

Elicitation lets the server request input mid-task, either with a form or with a URL that the user opens. Browser sign-in calls for URL mode, so the server has to read the client capabilities that Claude Code sends on connecting.

Both modes are open when Claude Code declares `elicitation: {form: {}, url: {}}`. It does this on connections using protocol revision 2026-07-28. From Claude Code v2.1.287 it also does so on revisions 2025-11-25 and older for stdio, `sse`, `http`, and `ws` servers in a user's Claude Code MCP configuration.

The remaining connections on those earlier revisions, claude.ai connectors among them, receive only `elicitation: {}`. That bare form permits form-mode requests and nothing else, so the design can't assume URL mode everywhere.

**Risk:** on Java MCP SDK 0.17.0 or earlier, a server can refuse a declaration that includes `form` and `url`. The Claude Code documentation entry for this is "MCP server rejected the elicitation capability". The team should check the SDK version first.

## Dashboard page

An entry with a `ui://` URI or the `text/html;profile=mcp-app` media type is an MCP Apps UI resource, a page that a host application renders. Claude Code keeps it out of `@` suggestions and the resource list tool's results, though it can still be read by URI. If the dashboard is our only resource, testers will see an empty resource list, which is expected.

## Triage skill

Serving the skill means implementing the Skills extension, the MCP extension that defines how servers list and deliver skills.